**Getting more than three fields back from Asana**

By default an Asana API record is compact and carries only `gid`, `name` and `resource_type`. To get more, the caller names the wanted fields separated by commas, reaching related objects with dots (`assignee.name`, `memberships.section.name`) and grouping with `(a|b)`. The list belongs in the query string of a GET, or in an `options` object next to `data` for POST and PUT. The asana-api skill in Anthropic's claude-tag-plugins repository identifies this option as `opt_fields`. Indented JSON, meant for development only, comes from a different one, `opt_pretty=true`.